**Repo's already checked out on my laptop. Which Claude product works on it there?**

Claude Code. Compared with Claude Tag and Cowork, it is the one that runs in your terminal or IDE, and it uses your local credentials and filesystem. Only you see the work, and it is best for hands-on coding in your own checkout.

Claude Tag can also do code work, but it does so from Slack, in an ephemeral cloud sandbox instead of on your local machine, and in a channel everyone there sees it. Cowork runs in claude.ai chat with your personal OAuth connectors and is best for personal research and drafting.